Holding a valid Bundle credential for a host does not guarantee that a Claude Tag request gets out. Imagine a Slack channel's Bundle with a credential that matches a request and, at that same channel level, a rule that refuses it. Agent Proxy, in an environment that Anthropic hosts, decides at the first level with any match, and there the refusal overrides both credentials and allow entries. Had the credential or an allow entry been the only match, the request would have passed. The overriding rule is a block entry, a domain entry in the Claude Tag API (beta, Claude Enterprise only).